**Are the apps people make with Anything all business software?**

Consumer apps show up too. Anthropic's case study on Anything cited Telefan, a streaming app launched by Laurent, a French film director, which uses voice-driven discovery to help people find thousands of hard-to-find French TV films. It also cited The Collective, a social app for making friends and meeting people in the Philadelphia area, built by a user with no engineering background. A third user was creating an AI radio station where listeners generate music through the ElevenLabs API and earn royalties when their tracks are played, with a discovery marketplace in development.